**If five agents in one session all have the `xlsx` skill attached, have I spent five slots of the skill limit?**

You've spent one. The limit in Claude Managed Agents (beta) is 500 skills per session, counted once across all of the session's agents, so a skill that several agents share isn't counted repeatedly. The other side of that rule is that the allowance belongs to the session as a whole: adding agents doesn't raise it, and no agent has a separate 500 of its own. To check a design, list the distinct skills across every agent in the session. Two agents that share 100 skills and each add 150 of their own come to 400, which is within the cap.